When a self-hosted Claude Managed Agents database on Kubernetes has grown past a few gigabytes, Helm needs to be told to wait for the schema migration that precedes server startup. The option for this is `--timeout 30m`, added to the server chart upgrade that you run from the new archive's top directory:

```bash
helm upgrade cma-server kubernetes/server/chart --namespace cma-server -f cma-server-values.yaml --wait --timeout 30m
```

With a smaller database, the same `helm upgrade` command for `kubernetes/server/chart` runs without the timeout option and keeps `--wait`.